**Worked example: two tasks and a background pull request in Claude Code on desktop**

Suppose a developer keeps a project on GitHub and uses Claude Code on desktop with the features that Anthropic released on February 20, 2026. She has two tasks to finish.

She completes the first task in a Claude Code session and opens a pull request (PR). Because the code is hosted on GitHub, the desktop app can monitor the PR. Claude Code follows its status through the GitHub CLI, which it runs under the hood, and tracks which CI (continuous integration) checks pass and which fail.

Before moving on, she turns on two options. Auto-fix has Claude automatically try to repair any CI failures it detects. Auto-merge has Claude try to merge the PR after all of its checks pass.

She then starts the second task. Meanwhile Claude Code keeps watching the first PR in the background, and when one of its checks fails, Claude attempts a fix. The goal is that by the time she switches back, the PR is ready to merge or, since she enabled auto-merge, has been merged automatically. These are attempts, so she looks at the PR status when she returns.

The second task is still unfinished when she has to leave her desk. It is a local desktop session, so she clicks "Continue with Claude Code on the web", which moves the session to the cloud. She can now pick the task up from the web or from her phone with the Claude mobile app.